**Delete a Message Batch on Google Cloud (Anthropic managed)**

On Google Cloud (Anthropic managed), Delete a Message Batch (from the beta API reference) is reached through `claude.googleapis.com`. The URL contains the project, the `global` location and the workspace, followed by `/invoke` and the batch path. The bearer token comes from a gcloud command. Deletion requires a batch that has finished processing, and an in-progress batch must be canceled first.

```bash
curl https://claude.googleapis.com/v1/projects/$ANTHROPIC_GOOGLE_CLOUD_PROJECT/locations/global/workspaces/$ANTHROPIC_GOOGLE_CLOUD_WORKSPACE_ID/invoke/v1/messages/batches/$MESSAGE_BATCH_ID \
    -X DELETE \
    -H 'anthropic-version: 2026-10-21' \
    -H "Authorization: Bearer $(gcloud auth application-default print-access-token)"
```